`budget_reached` names the pause that occurs at a session's spend cap in Claude Managed Agents (beta `managed-agents-2026-04-01`). Work paused there resumes when a budget update sent through `POST /v1/sessions/$SESSION_ID` is accepted. The new cap in that update has to exceed the list cost already consumed. For a session paused at a $25.00 cap, this body sets $40.00, expressed in cents:

```json
{ "budget": { "type": "limit", "max_list_cost": { "amount": "4000", "currency": "USD" } } }
```